# Briefing: The user-research skill in Anthropic's Design plugin

Anthropic's knowledge-work-plugins repository on GitHub contains a Design plugin, built primarily for Cowork, Anthropic's agentic desktop application, though it also works in Claude Code. One of its skills, `user-research`, is defined in `design/skills/user-research/SKILL.md` and helps plan, conduct and synthesize user research studies.

**Activation.** The skill is triggered by phrases such as "user research plan", "interview guide", "usability test", "survey design" or "research questions". It also applies when a user needs help with any aspect of understanding their users through research.

**Installation.** The plugin is installed with two commands:

```bash
claude plugin marketplace add anthropics/knowledge-work-plugins
claude plugin install design@knowledge-work-plugins
```

**Methods.** Six research methods are covered, each with its best use, sample size and time: user interviews, usability testing, surveys, card sorting, diary studies and A/B testing.

**Analysis.** The skill's analysis framework has four techniques. Affinity mapping groups observations into themes. An impact/effort matrix prioritizes findings. Journey mapping visualizes the user experience over time. Jobs to be done is a way to understand what users are hiring the product to do.

**Deliverables.** Four outputs are named. The research plan covers objectives, methods, timeline and participants. The interview guide holds questions, probes and activities. The synthesis report presents themes, insights and recommendations. The highlight reel collects key quotes and observations.